# Design note: how Cowork handles changes to an installed plugin

A Cowork plugin, a package of components such as skills and connectors, can change after installation because its marketplace has a newer copy or because you altered it. Cowork treats these cases with separate mechanisms.

**New content from a marketplace.** Cowork looks for a plugin's updates in the marketplace that the plugin came from. When that marketplace is a Git repository containing plugin packages, there are two ways to pull the latest plugins from it: select **Check for updates** on the marketplace, or turn on **Sync automatically**.

**Local edits.** An update could replace files that you changed by hand. To prevent a silent loss, Cowork detects local edits to a plugin's files and warns you before an update would overwrite them.

**Earlier versions of uploads.** Version history exists under a specific condition: the organization deploys Claude Desktop with its own model provider, and the plugin is one that you uploaded. In that setup, replacing or editing the plugin keeps the version that came before, with up to 20 kept. The plugin's **Files** tab lists them, and **Roll back** returns a chosen one to use. The versions belong to the plugin, so removing the plugin deletes them as well.

| Situation | Mechanism |
| - | - |
| Repository has newer plugins | **Check for updates** or **Sync automatically** |
| Update would overwrite local edits | Warning before the update |
| Uploaded plugin replaced or edited (Claude Desktop with the organization's own model provider) | Up to 20 versions, **Roll back** |